Before using a file with Claude, editors at a film post-production house email it to an IT colleague for approval. The queue is slow, and a developer there wants software to make the decision at upload time.

File checks do this. They are part of Inference hooks and are in beta for Claude Enterprise organizations, though some organizations can't use them. When a member uploads a covered file on claude.ai, its details go to the studio's own AI security server. That server allows or denies the upload before the file is stored or reaches Claude.

The developer shouldn't present this as a complete barrier. Only some uploads on claude.ai are covered, and not every Claude product or route into Claude is checked. Anthropic doesn't treat the check as a hard boundary, and a member determined to bypass it can do so.